**Does policy-monitor in claude-for-legal reread my whole outputs folder every time it sweeps? What if nothing has changed?**

Usually it reads only what is new. The policy-monitor skill in Anthropic's ai-governance-legal plugin takes the `Last policy sweep` date from the `## Outputs` section of its config and scans the output files dated after it. When no date is recorded, it scans every file and notes: "First sweep — scanning all outputs." When the folder is empty or has no new files since the last sweep, it reports with this message:

> "No new outputs since [last sweep date]. AI policy appears current with recent practice. Next scheduled sweep: [date]."

The date that sets this scope changes only after a human acknowledges a sweep's results.